After Claude downloaded a bus timetable for a commuter app, the developer searched the API response for the PDF and found nothing. He wondered where the file had gone, and what does travel to Anthropic.

With the browser use tool (`browser_toolset_20260801`), his own application runs the browser. The browser session, any downloads and any uploaded files remain in his environment, so the timetable is wherever his automation saved it. What leaves that environment is what he returns in tool results: screenshots, page text and tab state. These become part of his API request content. That content falls under the standard retention policy, or under a zero data retention (ZDR) arrangement for an organization that has one. The browser use tool is ZDR eligible, and restrictions apply to Covered Models.